`userSmsSession` and `GetSmsSessions` are the two user-level SMS session operations of the Zoom Phone API, as recorded in the partner-built Zoom plugin in anthropics/knowledge-work-plugins. Both use `GET` and take a `{userId}` in the path. The first gets a user's SMS sessions. The second, whose path ends in `/sync`, lists the user's SMS sessions in descending order.

```
GET /phone/users/{userId}/sms/sessions        userSmsSession
GET /phone/users/{userId}/sms/sessions/sync   GetSmsSessions
```